**Code review: a feature report that under-counts an RBAC Role's access**

This Python function calls the Claude API's List RBAC Role Permissions endpoint (part of the RBAC Roles API, for Claude Enterprise organizations only) to check whether a role has a product feature such as `chat`.

```python
def has_feature(role_id, feature, headers):
    url = f"https://api.anthropic.com/v1/organizations/rbac_roles/{role_id}/permissions"
    body = requests.get(url, headers=headers).json()
    return any(p["resource"]["type"] == "organization" and p["action"] == feature
               for p in body["data"])
```

**Comment 1: only the first page is read.** When `has_more` is true, the response's `next_page` cursor must be sent as the `page` query parameter:

```python
rows, params = [], {}
while True:
    body = requests.get(url, headers=headers, params=params).json()
    rows += body["data"]
    if not body["has_more"]:
        break
    params["page"] = body["next_page"]
```

**Comment 2: blanket rows are ignored.** An action on an `organization` resource can be a product-feature entitlement, an admin-panel permission entitlement (`permission_*`), or a blanket capability-access mode. The exact-match test misses the third kind. Code that enumerates per-feature grants should count a blanket row as granting every product-feature entitlement it covers; otherwise it under-reports the role's effective access.

**Comment 3: expand each mode correctly.** The mode `capability_access_all` covers every product-feature entitlement but one: `inference_hooks_inspection` is held only through its own row, so the exact match remains correct for that value. The mode `capability_access_all_ga` covers the subset of those entitlements that are for stable features, as the subset stands at permission-check time, so a stored expansion can go stale.

**Comment 4: do not over-report.** Neither blanket mode grants model-access entitlements, so the fix must not mark those as granted.